A release engineer named Dana queries the history of a heavily edited skill and gets exactly 20 entries back, although she knows her team has published far more. She suspects older revisions were lost.

The count of 20 is just the default page size of List Skill Versions, the Claude API beta endpoint at `GET /v1/skills/{skill_id}/versions`. Its optional `limit` query parameter controls how many results come back per page. It accepts values from 1 to 1000, and when it is omitted the page holds 20.

```bash
curl "https://api.anthropic.com/v1/skills/$SKILL_ID/versions?limit=1000" \
    -H 'anthropic-version: 2026-10-21' \
    -H "Authorization: Bearer $ANTHROPIC_API_KEY"
```

With `limit=1000`, the maximum, Dana gets up to 1000 versions in one response. A smaller value such as `limit=1` suits a widget that displays one entry at a time.